**A filter that has no effect and raises no error**

Beth, a hobbyist building a home automation app, set a script to run when she submits a prompt in Claude Code and added a filter so that it would trigger only sometimes. It runs on every prompt anyway, with no warning anywhere.

Her script is a Claude Code hook on the `UserPromptSubmit` event, and the filter is its `matcher` field. Some events have no matcher support and fire on every occurrence, and a `matcher` added to one of them is silently ignored. Those events are `UserPromptSubmit`, `PostToolBatch`, `Stop`, `TeammateIdle`, `TaskCreated`, `TaskCompleted`, `WorktreeCreate`, `WorktreeRemove`, `MessageDisplay`, and `CwdChanged`.

Beth removes the useless field. Since a command hook receives JSON context about the event on stdin, her script can inspect that input and decide for itself whether to act.